**Same kind of binary file in two Compliance API transcripts: one shows a stand-in marker, the other shows nothing. Bug?**

No, the two session families treat non-text content differently. In a local session (one that ran on a user's machine), non-text content appears as a placeholder. In a remote session (one that ran in the cloud), it is omitted. In both, file contents enter the transcript only by way of tool calls, and only text comes through. These endpoints are available to Claude Enterprise organizations.

OpenTelemetry logging for Cowork and Claude Code takes another approach: it records file paths. Claude Code can additionally capture file contents there if you turn on an optional, size-capped setting.